**Q: I've decided who gets what in Claude Enterprise. Do I just flip on Claude Code for the engineers and call it done?**

Not quite. Each surface, meaning a place members use Claude, is granted through your organization's roles, and it also has to be switched on organization-wide. Claude Code follows that same path, but it has an extra piece: a boundary configuration kept in Claude Code managed settings, which controls the files, commands and network destinations it can reach. Your platform lead owns that configuration. Bring them in at the same moment you plan the grant for any group getting Claude Code, so the boundaries are ready when access goes live.